**Client-side MCP helpers when the connector is off**

The client-side MCP helpers are SDK functions that convert between Model Context Protocol (MCP) types and Claude API types for applications managing their own MCP connection. They remain usable after an organization admin turns off **Allow access to the MCP connector**, because that Claude Console setting has no effect on self-run MCP clients. In Python, `async_mcp_tool` converts the tools and `client.beta.messages.tool_runner()` executes them. The Rust SDK doesn't include these helpers.

```bash
pip install "anthropic[mcp]"
```

The `mcp` extra requires Python 3.10 or later.